Better Stack is a plugin that appears in the Claude marketplace, where users can add it to Claude. Its listing describes Better Stack as offering seven things: cloud hosting, observability, error tracking, real user monitoring, incident management, AI SRE and an MCP server. That description is the listing's own summary of Better Stack, placed directly under the plugin's name.